# Practice problems: upgrading self-hosted Claude Managed Agents to 0.20.0

**1. A deployment is several releases behind, and nobody remembers which release it runs. Where is the number, and how many installs are needed?**

The number is in the name of the archive that the deployment was installed from. One install is enough on either Kubernetes or Docker Compose, because the releases in between don't need to be installed.

**2. On Kubernetes, an operator adds `release: 0.20.0` to the copy of `cma-server-values.yaml` but not to the sandbox values copy, `cma-values.yaml`. What happens?**

`helm upgrade` fails for the copy that lacks the line. Every copied values file needs it at the top level.

**3. After that is fixed, Helm reports success, yet one copy still has `image.tag` set to the previous release's images. What is running?**

The old images are. A copy that sets `image.tag`, `image.reference` or `image.references` has to point to the new images.

**4. A Docker Compose stack uses `docker-compose.egress.yml` as an extra file. What is wrong with this line?**

```bash
export COMPOSE_FILE=docker-compose.egress.yml
```

It omits the main file. `COMPOSE_FILE` must list every file, including `docker-compose.yml` and any `docker-compose.override.yml`:

```bash
export COMPOSE_FILE=docker-compose.yml:docker-compose.egress.yml
```

**5. An old Compose directory holds one Compose file that the team wrote and one file from the old archive that the team modified. How does each move to the new release?**

The team's own file is copied to the new Compose directory, and its relative paths are checked. The modified file is not copied, since that would discard the new release's changes. Its edits are repeated in the new release's version.